A finance lead at a coffee roaster wants one agent that works with spreadsheets, follows a procedure her team has packaged, and coordinates another agent they already built.

Two fields on a Claude Managed Agents agent address this, according to the launch-your-agent API reference. The `skills` array accepts Anthropic skills, whose `skill_id` is `xlsx`, `docx`, `pptx` or `pdf`, and custom skills referenced by id and version. The `multiagent` field makes the agent a coordinator over the agents it lists:

```jsonc
"skills": [{"type": "anthropic", "skill_id": "xlsx"},
           {"type": "custom", "skill_id": "skill_abc123", "version": "latest"}]
"multiagent": {"type": "coordinator", "agents": [{"type": "agent", "id": "agent_..."}]}
```

She picks `xlsx` for the spreadsheets, puts her team's custom skill id in place of `skill_abc123`, and fills in the existing agent's id under `agents`.